**Claude Haiku 5.5, Claude Sonnet 5.5, Claude Fable 5.2: reducing thinking**

Claude Haiku 5.5, Claude Sonnet 5.5 and Claude Fable 5.2 share a limitation under adaptive thinking, where the model decides per request how much to reason: prompt wording does not reliably make them think less. The control to use on these three is effort, a setting with calibrated levels that steers thinking depth. Lower it, then compare `thinking_tokens` in the response's usage across a sample of real traffic, along with latency and answer quality.